**One test assertion for both browser loop styles**

*We've got two code paths: the SDK tool runner for most jobs and a custom loop for a few. I'm writing tests for what happens after a browser action fails mid-turn. Do I need a different expected reply for each path?*

A single expectation covers both. With the beta browser toolset in the Anthropic Python and TypeScript SDKs, the tool runner (the SDK helper that runs the agentic loop) answers skipped calls the same way a correctly written manual loop does. Each call after the failure gets a `tool_result` marked `is_error`, with that call's `toolset_name` and the text "Not executed: an earlier action in this turn failed."

The difference is who produces the reply. The tool runner sends it for you, whereas your custom loop has to build the block itself.